"Sign out everywhere," a beta action on Claude Team and Enterprise plans, ends a member's sessions but leaves their membership intact. The person remains in the organization with the same role they had before, and their chats and projects are not deleted. This sets it apart from "Remove from team," which takes away the member's access to the organization and makes their seat available for someone else.